You can return to a Slack thread after Claude Tag has delivered its result and simply reply: doing so rebuilds the thread's sandbox, the environment where Claude does its work, and the loop begins again. In the stretch between the result and your reply, the thread stays in place but the sandbox has been released. Claude Tag's name for that stretch is the quiet period.